Support staff at a facilities ticket-triage product keep asking which clients must be served without Anthropic's extra safeguards. The engineering lead wants a short internal rule instead of case-by-case guesses.

Onboarding to Enterprise Frontier Safeguards (EFS) on Claude Platform gives three cases in which the platform treats someone as a customer without EFS:

1. The customer has no direct agreement with the platform. Only a direct agreement allows eligibility.
2. The customer has a direct agreement but isn't on Anthropic's eligibility list. The platform asks its Anthropic account team, and the customer stays without EFS until Anthropic approves them.
3. The customer's user profile shows `programs.efs.status` as `rejected`, which means declined or withdrawn. Marking the profile again doesn't change that status.

A client with neither EFS nor zero data retention (ZDR) has its requests sent through the workspace without EFS.